An agent on Claude Opus 5.6 polls vending machines through tools that the application runs. Its one-turn reminder disappears after the first round, and slipping a copy between two separately sent results causes a 400 error.

In the Messages API, a turn-scoped system message (beta header `mid-conversation-system-clear-at-2026-08-21`) is cleared by any later user message, including one with only `tool_result` blocks. Append it again after each results message. A `user` message cannot directly follow it, so collect the round's results first:

```json
[
  {
    "role": "user",
    "content": [
      { "type": "tool_result", "tool_use_id": "toolu_01", "content": "Lobby: low" },
      { "type": "tool_result", "tool_use_id": "toolu_02", "content": "Gym: full" }
    ]
  },
  {
    "role": "system",
    "clear_at": "next_user_message",
    "content": "Flag machines that need restocking."
  }
]
```

Earlier copies stay where they are. Claude Sonnet 5.5 might ignore a reminder that follows every tool result, so send reminders less often on that model.